Ingrid connects four small MCP servers to a university scheduling agent. No single server is large, so she is surprised when on-demand tool loading switches on under her `ENABLE_TOOL_SEARCH=auto` setting.

In the Claude Agent SDK, `auto` activates tool search when the definitions it can defer reach 10% of the model's context window, and the SDK measures one combined total, not a total per server. The count includes each MCP tool that isn't marked `alwaysLoad`, from any server, plus the built-in tools that load on demand. Core built-in tools such as Bash, Read and Edit load upfront and aren't counted.

Ingrid's four servers and the on-demand built-in tools together crossed the line. If her own tally still doesn't match, she should look at her plugins: a mod in one of them can defer a tool or load it upfront, which changes the count.